**A private channel Claude belongs to but can't read from elsewhere**

An events coordinator, Greta, plans a conference in a private Slack channel where Claude has been helping for weeks. From a direct message she asks Claude to summarize that channel's vendor discussion, and Claude says it can't read it. She considers inviting Claude again.

Membership isn't the issue. For Claude Tag, which is Claude working in Slack, a private channel is readable only from inside it. Even when Claude is a member, it can't read that channel from any other channel or DM.

Greta should ask for the summary in the private channel itself. If Claude weren't already a member, she would first invite it there with `/invite @Claude`. The invite lets Claude work inside the private channel, but it doesn't make the channel readable from anywhere else, so asking from her DM would still fail.